On Windows, a collector-header script for Claude Desktop on 3P (third-party deployments) should be a `.bat`, `.cmd` or `.exe` file. A `.ps1` file is executed a single time at the start, as it is for WSL sessions, SSH sessions and any using the `grpc` protocol. Should that one run fail, telemetry and the app's own events are exported without the script's headers. Otherwise chats, tasks and Code sessions rerun the script when tokens rotate and stop sending telemetry while it is failing. The script in question is the one configured in `otlpHeadersHelper`.